`Your organization's launcher didn't start Claude Code` is a card that Claude Desktop on 3P shows when a much older Claude Code version exits at once. The version comes from the corporate launcher, the program that an organization names to start Claude Code for Code sessions on macOS and Linux devices and SSH hosts. Such an old version can quit immediately because Claude Desktop passes an option that it doesn't know. The Code session doesn't start, and the version that the launcher runs is the thing to check.